**Will the PHP enum change alter what goes over the wire?**

A teammate told me that v1 of the Claude PHP SDK (API version `2026-10-21`) turns enum cases like `AllowedCaller::DIRECT` into their values when you pass them to `with()`. I figured that means different request bodies and differently shaped response objects. Do I need to rework both sides?

**Answer:** This change requires neither. The JSON that the SDK sends is the same as before, and objects that the SDK builds from a response aren't altered by it. The effect shows up when you pass a case to `with()` or a setter such as `withAllowedCallers()` and later read the property back. A comparison with the case is then false, so compare with `AllowedCaller::DIRECT->value`.